**How do I detect that the advisor limit was hit?**

*I set `max_uses` on the Claude API advisor tool to cap how many times my main model consults the advisor model per request. What shows up when it goes over?*

Look inside the `advisor_tool_result` block, which carries the outcome of a consultation. With the advisor tool (beta, type `advisor_20260301`), exceeding the cap makes that block's `content` an error object instead of advice:

```json
{"type": "advisor_tool_result_error", "error_code": "max_uses_exceeded"}
```

So your parsing code should not assume that `content` always holds guidance. Check whether its `type` is `advisor_tool_result_error`, then compare `error_code` with `max_uses_exceeded` to confirm that the per-request consultation cap is the cause.